Enterprise-managed auth, the model in which an admin authorizes a Claude connector once for a whole Team or Enterprise organization, includes a control over how members may connect. An admin can require that a connector only ever connects through managed authorization. The effect of that requirement is that personal accounts stay out of work tools.